**I run HR administration for my company and we use Paycor. Am I right that the Paycor WISE Assistant plugin for Claude is meant for people in my kind of role?**

Yes. HR administrators are the audience that the Claude marketplace listing for Paycor WISE Assistant names. The listing says that the plugin gives them "a faster, more intuitive way to work with HR, payroll, time, attendance, and reporting information." That covers five areas of information: HR, payroll, time, attendance and reporting. The words "faster" and "more intuitive" are the listing's own description of the plugin, which connects Claude to Paycor's workforce intelligence experience.